Spring cleaning at a fishing forecast app produces a puzzle. The developer sets out to remove some retired Claude Managed Agents resources with Terraform, and the run fails on one that is protected.

This is `deletion_protection` in the Anthropic Terraform provider (beta). It is on by default, and destroying or replacing a protected resource fails until protection has been turned off in a separate apply. The order is:

1. Turn `deletion_protection` off on that resource and apply this change by itself.
2. Run the destroy, or the apply that replaces the resource.

The default is not a blanket safety net, because not every resource type has the setting, and those without it are unprotected. The plan deserves a read before either step. An assistant running Terraform for the developer should show the plan first, and apply, destroy or turn protection off only once the developer agrees.